**Our Claude Console organization is managed through our cloud provider. I figured that's enough to set Enterprise Frontier Safeguards buckets for our Google Cloud projects. Is it?**

It isn't. The beta data controls API, which sets keys and buckets for Enterprise Frontier Safeguards (EFS, also in beta) on Google Cloud's Agent Platform, needs a Claude Console organization that is not managed through a cloud provider.

Two more requirements apply:

- You must prove that you own each project that sends requests or holds a key or bucket. If requests come from one project and the bucket lives in another, both need proof.
- Anthropic must approve you to set keys and buckets.

The setup guide from your Anthropic account team explains how to meet all three.